After a configuration mix-up, the lead developer of a fitness-coaching app isn't sure which Claude workspace the staging server actually uses. He starts writing a separate HTTP client just to see the response headers.

That isn't needed. The Anthropic SDKs include a raw-response accessor, which returns response headers such as `anthropic-organization-id` and `anthropic-workspace-id`. His backend is TypeScript, so he uses `.withResponse()`.

Teams on other languages use these names:

- Python: `with_raw_response`
- Java: `.withRawResponse()`
- C#: `WithRawResponse`
- Go: `option.WithResponseInto()`
- PHP: `->raw`
- Rust: `.with_response()`

Ruby is the exception. In the Ruby SDK, headers are read through middleware. On Claude Platform on AWS, the raw-response accessor is also how to read the AWS request ID in `x-amzn-requestid`.